Since the API already rejects unsupported media types, lengths and formats with an actionable error, SDK code leaves that validation to the API and transmits the caller's request intact, with nothing hoisted, merged, reordered, defaulted or dropped. Checks on the client are reserved for things that never reach the API, a local file's size being one example, and any limit the client imposes to protect itself must be configurable. Those rules are recorded in `CLAUDE.md` of the `anthropic-sdk-typescript` repository.